**Which Claude GitHub App permissions does the Claude Code GitHub Action actually need? The install screen lists more than I expected.**

The Claude Code GitHub Action depends on three of the Claude GitHub App's permissions, and it needs read and write access on each. Contents access allows Claude to change files in the repository. Issues access allows Claude to reply on issues. Pull requests access allows Claude to open PRs and push changes. The longer list on the install screen is normal: the same app serves other Claude features that integrate with GitHub, so installing it also grants the permissions those features use, beyond the three that the Claude Code GitHub Action relies on.